Frustrated that some Go downloads fail, the author of a backup utility keeps extending her agent's allowlist. She has added `goproxy.io`, `go.dev` and `proxy.golang.org`, and the behavior has not changed.

Under `limited` networking in Claude Managed Agents (beta), Go's module services and sites get special handling that `allowed_hosts` cannot relax. Even when listed, they accept only some `GET` and `HEAD` requests.

A separate list decides which modules are served well. `proxy.golang.org` and `sum.golang.org` fully serve most modules whose host is a well-known public one, such as `github.com`, `golang.org` or `k8s.io`. Anthropic maintains that list of module hosts, and entries in `allowed_hosts` do not alter it.

For a module hosted elsewhere, she should add the module's own host, plus any host storing its code, to `allowed_hosts` and have the agent set `GOPRIVATE` in each session. That setting skips verification against `sum.golang.org`, so it suits trusted hosts only.